**Q: We already keep API guidelines in a Claude Code skill called `api-review`. Can pull request reviews follow it without us duplicating the text?**

Yes. Claude Code's Code Review can include a skill's `SKILL.md` through the root `REVIEW.md`, the file for review-only instructions. Put `@` and the path on a line of its own, in the form `.claude/skills/<folder>/SKILL.md`:

```markdown
# Review instructions

Report at most five Nits per review.

@.claude/skills/api-review/SKILL.md

Treat any change under `migrations/` as Important.
```

Write the path from the repository root, and keep the skill's folder directly under `skills/`, with no extra nesting. Protect the branch that `REVIEW.md` is read from, because Code Review includes a skill file only from a protected branch. The review receives only the body of `SKILL.md`.